**The fail-fast RTMS profile**

The fail-fast profile is the development and testing configuration in the RTMS (Real-Time Media Streams) bot example of the Zoom plugin, a partner-built Claude plugin in anthropics/knowledge-work-plugins. It limits the bot to 2 initial connection attempts with a 2s delay and 1 reconnect attempt with a 1s base delay. It also cuts the wait for the `meeting.rtms_started` webhook to 1 minute.

```bash
export RTMS_CONNECTION_MAX_ATTEMPTS=2
export RTMS_CONNECTION_RETRY_DELAY_MS=2000      # 2s
export RTMS_RECONNECT_MAX_ATTEMPTS=1
export RTMS_RECONNECT_BASE_DELAY_MS=1000        # 1s
export RTMS_WEBHOOK_WAIT_TIMEOUT_MS=60000       # 1min
```